**What exactly is LOIS, and can I use it with Claude?**

LOIS is Filevine's legal AI assistant, and yes, there is a way to use it with Claude. A LOIS connector is listed in the Claude marketplace at claude.com/marketplace/plugins/lois, where an "Add to Claude" link lets you add it. The listing sums up its purpose in one line: "Ask questions about your Filevine matter documents and get answers grounded in them." To use the connector, you need a Filevine account with the LOIS product.